**A gateway needs betas disabled, but auto mode needs server checks**

Normally, readying Claude Code self-hosted runners for server-side auto mode checks means deleting two settings that switch the checks off: `CLAUDE_CODE_DISABLE_EXPERIMENTAL_BETAS=1` and `CLAUDE_CODE_AUTO_MODE_SERVER=0`. Some gateways or cloud providers require the first one. Leave it in that case, and enable the checks with `CLAUDE_CODE_AUTO_MODE_SERVER=1`, placed in the runner's environment or, when the betas setting lives in managed settings, there. Direct Anthropic API or `HTTPS_PROXY` traffic isn't covered by this override. Self-hosted environments are in public beta for Team and Enterprise plans.

```
CLAUDE_CODE_AUTO_MODE_SERVER=1
```